`RateLimitError`, the 429 class in the Claude Python and TypeScript SDKs, also catches `EnforcedSpendLimitReachedError`, the class for the spend-cap error code. Each error code has a class of its own, and a class catches its subclasses too, so the narrower one goes first. In this Python example, `send_request()` stands for the application's API call:

```python
try:
    send_request()
except anthropic.EnforcedSpendLimitReachedError:
    ...
except anthropic.RateLimitError:
    ...
```

TypeScript names the narrow class `Anthropic.EnforcedSpendLimitReachedError`. C# has the same relationship: `AnthropicRateLimitException` also catches `Anthropic.Models.AnthropicEnforcedSpendLimitReachedException`.